An application's code can contain no mention of threading while its outgoing Claude API requests carry a `thread` field anyway. The explanation is that some SDK helpers and tool runners insert the field themselves, which turns on message threads, the feature that spares later calls from uploading the earlier conversation again. Before planning to add threads as a latency fix, capture an outgoing request and check it for `thread`, since the feature may be running already.